**AI Fluency for Scientists (beta): course profile**

Claude Academy offers AI Fluency for Scientists (beta) as a structured program in approaching scientific work in an AI-fluent way. Its audience is working scientists in the life sciences, whether their work is bench, computational or clinical, and it assumes no earlier experience with AI. The course runs to 40 lessons and about 3 hours in total. A single lesson takes between 2 and 7 minutes, and most are hands-on exercises done in Claude. Finishing the course does not earn a completion badge.

The lessons are grouped into six parts:

1. **Lay the groundwork.** Learners plan how they will collaborate with AI and set rules for which data they will share.
2. **Give AI the context and goals it needs.** This part covers what an AI must know to be helpful and how to make that context persist between sessions.
3. **Build good habits for working with AI.** Learners pick up seven habits that apply to any AI tool.
4. **Learn to work agentically.** The topic is handing over a whole workflow.
5. **Find the edge of Claude's evolving capabilities.** Learners get a first-hand sense of how far AI can go today.
6. **Set benchmarks for the progress that matters to you.** The final part gives a repeatable way to measure AI on one's own tasks.

Three things get built along the way. The first is a workspace in which Claude already knows the learner's research, so it no longer has to be explained. The second is an agent that finds new papers in the learner's field and reports on them every week. The third is a five-task benchmark that shows whether a new model is better at the learner's work.